**Q: How do I tell whether some author's repo is a Claude Code plugin marketplace?**

Check the top level of the repository for a `.claude-plugin/marketplace.json` file. A marketplace is a catalog of plugins, and that JSON file is where a repository defines the catalog. When plugin authors run their own third-party marketplace for Claude Code, it is usually a GitHub repository with `.claude-plugin/marketplace.json` sitting at the root. "Usually" matters here: GitHub is the common case rather than a universal rule.

The same file holds a `name` field, which is the marketplace name you type after `@` when installing a plugin. Finding the file tells you nothing about safety, because Anthropic doesn't review third-party marketplaces.